**Comparing the two components of Cerebrium Skills**

The Claude marketplace lists a plugin called Cerebrium Skills at claude.com/marketplace/plugins/cerebrium-skills. Its summary promises two things, official Cerebrium agent skills and a hosted docs MCP (Model Context Protocol), and the plugin includes two components that the listing describes in different ways.

| Component | How the listing describes it |
|---|---|
| Cerebrium Docs | Connects to cerebrium.ai |
| cerebrium | A skill to use for any Cerebrium task |

Cerebrium Docs is described by where it connects. Its entry is a single short line naming cerebrium.ai, and no tasks are attached to it in that line.

The cerebrium skill is described by when it should be used. Its entry opens with the words "Use for any Cerebrium task" and then gives specific cases:

- deploying Python code to serverless GPU or CPU
- writing or fixing cerebrium.toml
- choosing hardware and regions
- calling deployed endpoints, such as REST, streaming and WebSocket ones

These cases are examples within a broad scope, since the stated use is any Cerebrium task. A developer who has a broken cerebrium.toml file, a developer who is deciding which region to deploy in, and a developer who needs to call a WebSocket endpoint that is already deployed all have tasks that the skill's description names. Both components belong to the same plugin, Cerebrium Skills.